**`with` expressions on Claude API messages in the C# SDK v13**

A `with` expression, which makes a modified copy, has to target a role class such as `UserMessageParam` in v13 of the `Anthropic` package. The `MessageParam` union exposes `Role` and `Content` for reading only, whereas the v12 class let you set both.

```csharp
// userMessage is a UserMessageParam
var updated = userMessage with { Content = "Hello, Claude" };
```

Five members of the union give you the role's class: `TryPickUser`, `TryPickAssistant`, `TryPickSystem`, `Switch`, and `Match`.